An airline-lounge kiosk tells Claude about gate changes by inserting operator notes into the running chat. Its TypeScript code drops each note wherever the array happens to end, and sometimes at the very start. These notes are mid-conversation system messages, entries with `role: "system"` inside `messages`, and the Claude API sets three rules for their position.

The entry must follow a user message, or an `assistant` message that ends in server-tool use. It must be either the last item in `messages` or be followed by an `assistant` turn. It can never be `messages[0]`.

```typescript
messages: [
  { role: "user", content: "Where do I board?" },
  { role: "system", content: "Gate changed to B12." },
  { role: "assistant", content: "Your gate is now B12." },
  { role: "user", content: "How far is that?" },
],
```

The model must also support the feature, since unsupported models return a 400.